Who approved that deployment call? A DevOps lead named Hana asks this after Claude Code used a deploy tool exposed by an MCP server. She can't tell whether a developer clicked yes or whether a rule let it through.

Claude Code's `tool_decision` OpenTelemetry event answers it. For an MCP call, the event records whether the call was allowed or denied, and whether that decision came from configuration, from a hook, or from the user.

To see which server and tool the decision was about, Hana's team enables the logs exporter and sets `OTEL_LOG_TOOL_DETAILS=1`. The event then also carries a `tool_parameters` payload containing `mcp_server_name` and `mcp_tool_name`, so she can filter down to the deploy tool on that particular server.